Creating a contract, changing one and looking up when it pays out each have a matching tool when Claude is connected to a Deel account. Creation is named in `create_a_new_contract` and, for EOR (employer of record) contracts, in `create_contract_for_eor`. Amendment corresponds to `amend_contract`, and payment dates correspond to `get_contract_payment_dates`. All four belong to the Deel plugin, which is listed in the Claude marketplace.